Listing hosts in Claude Code's `sandbox.network.allowedDomains` does less than a strict allowlist would. It spares those hosts the approval prompt, but an engineer remains free to approve some other host or to extend the list in personal settings. A platform team that wants its own list to be final, with unlisted hosts turned away and no prompt shown, needs one more key in the managed settings it deploys through MDM or the admin console. That key is `sandbox.network.allowManagedDomainsOnly`, set to `true`.